A new hire on a mobile team is tidying Claude Code's add-ons in VS Code. She needs to set options on one plugin, understand why another failed to install, and avoid switching off something her team shares.

Claude Code 2.1.285 updated the Manage plugins dialog in VS Code in three ways that match her needs:

- Installing a plugin that has options brings up a plugin options form that asks for the unset ones. A gear on the plugin's row changes them later.
- A failed plugin action opens a popup that explains it and, where there is one, offers the fix.
- The dialog asks before removing a marketplace, or before turning off a plugin that the project's shared `.claude/settings.json` turns on.

If she tries to disable a plugin enabled in that shared file, she is asked first.